`HTTPS_PROXY` and `HTTP_PROXY` are standard proxy environment variables that Claude Code respects. `HTTPS_PROXY` is the recommended one, and `HTTP_PROXY` covers the case where HTTPS is not available.

```bash
# HTTPS proxy (recommended)
export HTTPS_PROXY=https://proxy.example.com:8080

# HTTP proxy (if HTTPS not available)
export HTTP_PROXY=http://proxy.example.com:8080
```

Export either one before launching Claude Code, since shell variables are read once at startup. SOCKS proxies are not supported by Claude Code.